**Inventory of API keys**

*Want a nightly dump of every API key in our Anthropic org. Endpoint?*

Use `/v1/organizations/api_keys` in Claude's Admin API, the API for managing an organization. The Python SDK accessor is `client.beta.organization.api_keys`, with two methods: `list` and `update`. Your nightly job needs `list`:

```python
for key in client.beta.organization.api_keys.list():
    print(key)
```

The spelling changes by surface. REST and Python use an underscore (`api_keys`), TypeScript uses `apiKeys`, and the `ant` CLI uses a hyphen: `ant beta:organization:api-keys list` and `ant beta:organization:api-keys update`. If the dump groups keys by workspace, note that on API version `2026-10-21` the responses carry `scope` and no longer include `workspace_id`.